**I've set the provider, the resource name and a credential for Microsoft Foundry in Claude Desktop on 3P. Is that the whole configuration?**

One required key is missing from your list. A Claude Desktop on 3P deployment with Microsoft Foundry must also set `inferenceModels` to a list of Microsoft Foundry deployment names.

In the in-app configuration window (**Developer > Configure Third-Party Inference…**), go to **Models** and add at least one **Model list** entry, using the deployment name from Microsoft Foundry. The full set is then `inferenceProvider` set to `foundry`, `inferenceFoundryResource`, exactly one credential source, and `inferenceModels`.